# Case study: a chart-reading assistant leaves Claude Haiku 4.5

A team runs an assistant that takes chart images, locates regions with bounding boxes, and answers questions. Its calls pass through LiteLLM to the Messages API. After the team pointed it at Claude Sonnet 5.6, three issues needed attention.

**Boxes landed in the wrong place.** No request failed, yet highlights were offset. The rescaling code still held the limits for Claude Haiku 4.5:

```python
# Before: Claude Haiku 4.5
MAX_LONG_EDGE_PX = 1568
MAX_VISUAL_TOKENS = 1568

# After: Claude Sonnet 5.6
MAX_LONG_EDGE_PX = 2576
MAX_VISUAL_TOKENS = 4784
```

With Claude Sonnet 5.6, the lower limits can give wrong point or bounding-box coordinates without raising an error. The higher limits also affect cost: the team's 2,000×1,500 charts use about 2.5 times as many tokens as before.

**The screen sat silent while the model reasoned.** Thinking is always on in Claude Sonnet 5.6, and each thinking summary arrives only after the reasoning finishes. Streaming summaries therefore can't serve as a live progress display. The options are to show progress another way or to use thinking titles, a beta feature. The team added its own progress indicator. It also reviewed timeouts, because LiteLLM and other clients that wait for text need to avoid timing out while Claude thinks.

**The capacity plan assumed Priority Tier.** The team held a Priority Tier commitment, which Claude Sonnet 5.6 doesn't support. It redid the plan for this workload without Priority Tier. The same step applies to commitment holders moving from Claude Sonnet 4.6, Sonnet 4.5 or Sonnet 4.